Moving from a raw HTTP lookup to the Anthropic Python SDK requires no renaming when the data is Claude model metadata. Each JSON key in a Claude Models API response matches a Python attribute on the model object: the identifier is `id`, the label is `display_name`, the token limits are `max_input_tokens` and `max_tokens`, and feature support sits under `capabilities`. This shortened response describes Claude Opus 4.8:

```json
{
  "id": "claude-opus-4-8",
  "display_name": "Claude Opus 4.8",
  "max_input_tokens": 1000000,
  "max_tokens": 128000,
  "capabilities": {
    "image_input": {"supported": true}
  }
}
```